**When an undiagnosed machine gets lockout advice**

Suppose a plant's worst asset by month-to-date downtime has a seizure or a repeat failure in its records, and no diagnosis has followed. That combination is enough for lockout to be raised. The same happens if the asset is on the lockout list or is under repair. These are the conditions under which the Claude for Manufacturing plugin's morning-plant-pulse skill includes lockout in the machine decision on its short Operations page.